Conversations & SMS for GoHighLevel, a MakeBox plugin on the Claude marketplace, is made up of one connector and eight skills. The connector is named Makebox Ghl and connects to `mcp.makebox.ai`. The eight skills, each covering a kind of task, are `comment-for-team`, `export-messages`, `more-gohighlevel-tools`, `reply-in-conversation`, `schedule-message`, `summarize-conversation`, `tidy-inbox` and `use-message-templates`.